Order by Cash App, a Claude marketplace plugin for local food ordering, names seven tools in its listing on claude.com:

- `discover-nearby-restaurants`
- `get-multiple-menus`
- `get-restaurant-ordering-view`
- `get-single-menu-view`
- `get-single-menu`
- `create-cart`
- `app_create-cart`

Six of the names use hyphens alone, while `app_create-cart` also contains an underscore after its `app` prefix.